# Two records for one scheduled job: the run and the session

In Claude Managed Agents (beta, header `managed-agents-2026-04-01`), a scheduled deployment lets an agent start sessions on a cron schedule. The platform tracks a trigger attempt separately from the work that follows it, and each has its own record.

The first record is the **deployment run**. One is written every time the deployment attempts to trigger, whether or not a session results. Attempts can fail, for instance when the `environment` resource has been archived or when session creation is rate-limited. Because failed attempts are recorded too, trigger outcomes can be tracked independently of any session's lifecycle.

A run object has `"type": "deployment_run"` and an ID such as `drun_01abc124`. It names its parent in `deployment_id`, stamps the attempt with `created_at`, and identifies the agent with its version, as in `{"type": "agent", "id": "agent_01ghi789", "version": 3}`. The cause of the attempt is in `trigger_context`, for example `{"type": "schedule", "scheduled_at": "2026-05-09T00:00:00Z"}`.

The second record is the **session**. A successful run creates an active session and stores the link to it in `session_id`, spelled `sessionId` in Java, `sessionID` in PHP, and `SessionID` in C# and Go. What the session does afterward is reported by its session events, which arrive through the event stream or webhooks.

Webhooks also cover the deployment side, in two groups. Deployment events report changes in the deployment's lifecycle, and Deployment run events report how each scheduled run turned out. The `data.id` of a `deployment_run` webhook event is the run ID, and `GET /v1/deployment_runs/{deployment_run_id}` returns the run for that ID.